A due-diligence product launches eight agents in parallel over the same company report. One examines finances, another staffing, another suppliers, and each assembles its own slightly different prompt around the report. Input charges dominate the bill, although caching is switched on everywhere.

Claude prompt caching is a prefix match on exact bytes, and an entry is readable only after its response begins streaming. N parallel workers with slightly different prompts over the same context therefore write N separate cache entries and read none of each other's. These eight agents produce eight writes.

When input cost dominates, two designs on the Claude API turn those writes into reads. The product can run fewer parallel lanes over a byte-identical shared prefix, with each worker's differing question placed after the `cache_control` breakpoint. Alternatively, a single worker can make N sequential passes over the report.